**How can I see what's been pinned in a Zoom Team Chat channel, or look up a message someone forwarded?**

The Chat Messages tag of the Zoom Team Chat API covers both. GET `/chat/channels/{channelId}/pinned` lists a channel's pinned history messages (`listChannelPinnedMessages`), and GET `/chat/forwarded_message/{forwardId}` gets a forwarded message (`getForwardedMessage`), identified by a `forwardId`.

A third operation in that tag acts on channel messages: PATCH `/chat/channel/message/events` performs operations on the message of a channel (`PerformMessageOfChannel`). Its path uses the singular `channel`, whereas the pinned endpoint uses the plural `channels`. These paths appear in the Zoom plugin's `team-chat.md` inventory in anthropics/knowledge-work-plugins and are relative to `https://api.zoom.us/v2`.